`copyedit_section.md`, which sets Claude's copy-editing task in Anthropic's Clinical Trial Forecast skill, has two rules about tables. When a paragraph carries more than three comparable numbers, Claude is to move them into a table, or into the existing table, and keep the prose for the argument. Every table also gets a short paragraph under it saying what the rows contribute and why they carry their weight. If the input already has such a paragraph, it is kept and made readable.